**`--plugin-dir` and skills-directory plugins in Claude Code**

`--plugin-dir` plugins and skills-directory plugins (those under `~/.claude/skills/` or `.claude/skills/`) load in place on your machine. Claude Code reads them from the directory where you keep them and makes no copy in its plugin cache. Archives need one extra step: a `.zip` passed to `--plugin-dir`, or an archive passed to `--plugin-url`, is extracted into a session temp directory first.